A water utility's onboarding form has one field for "project name," and the backend is meant to look that name up and attach a budget code to the matching claude.ai project.

The lookup needs another source. Requests for Claude Enterprise project tags (Admin API, beta for eligible organizations) identify a project by ID, and the project tag endpoints don't list projects. The form should collect or join to an ID, which has one of two prefixes: `chan_` for a project in the new projects experience, and `claude_proj_` for a classic project. Both kinds go in the same position, so one Python function serves them:

```python
import anthropic

client = anthropic.Anthropic()

def set_cost_code(project_id, code):
    return client.beta.organization.apps.projects.tags.update(
        project_id,  # starts with chan_ or claude_proj_
        tags={"cost_code": code},
    )
```

A `chan_` ID can be copied from the project's URL. A `claude_proj_` ID comes from a CSV export in claude.ai, the Analytics API or the Compliance API.